**From a single query to a reusable research module**

Someone learning to build research agents may first want a quick answer to an independent question, then an investigation that remembers earlier findings across turns, and finally functions that an application can reuse. These needs map to a stateless agent, a stateful agent with memory, and a production module, in rising order of sophistication. The Claude Cookbook walks through all three in Python with the Claude Agent SDK in its September 12, 2025 recipe titled "The one-liner research agent".